A student copied an agent demo into a fresh GitHub repository, triggered a build, and saw nothing happen and no error to explain it. One known cause in Anthropic's archived riv2025-long-horizon-coding-agent-demo is missing issue labels. Its GitHub workflows fail silently if the labels `agent-building`, `agent-complete` or `tests-failed` don't exist in the repository.

The fix is to create all three with the GitHub CLI, replacing `OWNER` and `REPO` with her own account and repository names:

```bash
gh api repos/OWNER/REPO/labels -f name="agent-building" -f color="FBCA04"
gh api repos/OWNER/REPO/labels -f name="agent-complete" -f color="0E8A16"
gh api repos/OWNER/REPO/labels -f name="tests-failed" -f color="D93F0B"
```

Each command sets a name and a color: `FBCA04` for `agent-building`, `0E8A16` for `agent-complete` and `D93F0B` for `tests-failed`.